When web searches run inside code execution on the Claude API, what Claude reads is the code's output. The nested search blocks that the code consumed appear in the API response by default, but Claude doesn't read them. Removing them therefore shortens the response and leaves token usage unchanged. That is the effect of `"response_inclusion": "excluded"` on the web search tool, which requires `web_search_20260318` or later and applies to code execution calls completed in the same response.